Marcus builds small tools for a bike shop. While trying the Anthropic API from Python, he pasted his secret key into the first cell of his Jupyter notebook. Before every Git commit he deletes that line by hand, and last week he nearly forgot.

A `.env` file ends that routine. It is a separate file that holds the key, and it belongs in the same directory as the notebook. Marcus puts one line in it, using his real key as the value:

```bash
ANTHROPIC_API_KEY="your-api-key-here"
```

The Anthropic API key now lives outside his code, which prevents it from being committed to version control by accident. One more step is always needed: `.env` must be added to the `.gitignore` file. His notebook then reads the key through the `python-dotenv` package:

```python
from dotenv import load_dotenv
load_dotenv()
```